Labeling an existing Google Cloud KMS key for use as a Claude customer-managed encryption key (CMEK) takes one gcloud command and leaves the key's other labels in place. Project, location, key ring and key name all appear in the full resource name:

```text
projects/<your-project-id>/locations/<region>/keyRings/<your-keyring-name>/cryptoKeys/<your-key-name>
```

Combine those four values with your Anthropic organization ID, in lowercase, and pass them to `gcloud kms keys update`:

```bash
gcloud kms keys update <your-key-name> --project=<your-project-id> --location=<region> --keyring=<your-keyring-name> --update-labels=anthropic-org-<ORGANIZATION_UUID>=true
```